# Why requiring Claude Code's organization sign-in takes a file on the computer

Settings from the Enterprise Admin Console reach Claude Code when a developer signs in to the organization. They are a client-side control rather than a security boundary, and the console alone has no way to make anyone sign in. Developers who skip the sign-in or sign out can still run Claude Code in the terminal and in VS Code with their own provider, Claude login, or API key, outside every console setting.

Managed settings on the developer's computer close this gap. The administrator first turns on sign-in from Claude Code. An organization that removed its managed settings then deploys one small file, and an organization that kept them adds the same keys to what it has:

```json
{
  "forceLoginOrgUUID": "xxxxxxxx-xxxx-xxxx-xxxx-xxxxxxxxxxxx",
  "enforceAnthropicSignIn": true,
  "requiredMinimumVersion": "2.1.336"
}
```

The first two keys are easy to confuse. `forceLoginOrgUUID` makes the computer follow the organization's console and refuse other organizations. It doesn't demand a sign-in, so someone who never signed in, or who ran `claude auth logout`, can still start a session on a cloud provider. `enforceAnthropicSignIn` supplies the requirement: a session on a cloud provider or a gateway starts only when the developer is signed in to the organization. Its value is `true` with no quotation marks, and otherwise Claude Code doesn't start.

One kind of computer must not receive `enforceAnthropicSignIn` or `requiredMinimumVersion`: one that also runs Claude Desktop on the organization's provider. There, `enforceAnthropicSignIn` causes Claude Code to refuse the sessions that Claude Desktop starts, even for a signed-in developer. Sessions in the Claude and Code tabs stop, and so do scheduled tasks.